`anthropic-version` is an optional string header accepted by Get Workspace, the Claude API endpoint that fetches a single Workspace with `GET /v1/organizations/workspaces/{workspace_id}`. Anthropic's curl examples for this endpoint set it to `2026-10-21`, and they use the same value for the direct Claude API, for Claude Platform on AWS and for Google Cloud (Anthropic managed).

```bash
-H 'anthropic-version: 2026-10-21'
```